**A family-planner app gets a dosing question**

A household-planning assistant built on Claude Opus 5.6 may one day be asked how much over-the-counter medicine a child should take. Anthropic wants that figure to come from the product's label rather than from the model's memory, and it provides system prompt text for the purpose. The developer copies the Claude Opus 5.6 version word for word, because other models, such as Claude Fable 5.2, have differently worded versions. This text is the medication dosing block, enclosed in `<medical_guidance>` tags.